A language-learning app uses Claude in two places. A live tutor answers students as they type, and a separate job writes thousands of practice exercises for next month's lessons. The developer wants to lower the bill and wonders which workload can be handled differently.

The exercise job suits the Message Batches API on Claude Platform, which processes many Messages API requests asynchronously at half the standard cost. It fits when volume is large, immediate responses are not required and cost efficiency matters. Typical uses are large-scale evaluations, moderation of user-generated content, analysis or summarization of large datasets, and bulk content generation such as product descriptions or article summaries.

The tutor needs an answer right away, so it stays on one-at-a-time synchronous Messages requests. The exercises are bulk content generation and move into a Message Batch.